A platform engineer at a retailer is about to turn on activity exports for Cowork and must decide where the data should land. Support staff want to search the logs, an analyst wants complex queries, and the on-call team wants alerts.

Cowork monitoring, available on Team and Enterprise plans, sends events over the OpenTelemetry logs/events protocol, and the logs backend determines which analyses are possible:

* **Log aggregation systems**, such as Elasticsearch or Loki, give full-text search and log analysis, which matches the support staff's request.
* **Columnar stores**, such as ClickHouse, give structured event analysis and complex queries, which suits the analyst.
* **Observability platforms**, such as Honeycomb or Datadog, give advanced querying, visualization, and alerting, which covers the on-call team.

He should choose according to the analyses that matter most. Sessions on a user's computer need Claude desktop app version 1.1.4173 or later to export events.